**The feedback-survey transcript share in Claude Code 2.1.224**

The feedback-survey transcript share is the upload Claude Code makes, with your consent, when you share a transcript from its feedback survey. Version 2.1.224 (August 7, 2026) widened it to include the model settings of the last request. Those settings are the system prompt, which contains your `CLAUDE.md` instructions, the tool definitions, and the model parameters. Secrets continued to be redacted as before. When the share is too large, these newly added fields are the first to be dropped.